**What stops Claude Cowork from deleting my files or buying something on my behalf?**

Anthropic's Claude Cowork product guide names two safeguards, and it words them differently. The first is a requirement: Claude requires your permission to delete files. The second is described as "strong guidance" for Claude to require explicit confirmation in five situations. Those are solving captchas, making purchases or engaging in financial transactions, handling sensitive data, deleting files, and modifying system files. File deletion therefore appears under both safeguards, while a purchase falls under the strong guidance to get your explicit confirmation.